**Q: Beginner here, using Claude through Microsoft Foundry hosted on Azure. I want to tell Claude something new, as the operator, after several turns. Which models let me do that?**

The feature is called mid-conversation system messages. You append a message with `role: "system"` to the `messages` array of a Messages API request, and the text is applied as a system instruction rather than as ordinary user text. Microsoft Foundry (hosted on Azure) supports it through the Messages API on six models:

- Claude Opus 5.5
- Claude Opus 5
- Claude Opus 4.8
- Claude Sonnet 5.6
- Claude Sonnet 5.5
- Claude Haiku 5.5

A system message with content cannot be the first entry in `messages`. Instructions that apply from the start belong in the top-level `system` field.